**A month-end run of tres-asc845-swap-reprice-skill, in order**

The GitHub repository anthropics/claude-plugins-community hosts the TRES Finance plugin for Claude Code. One of its skills, tres-asc845-swap-reprice-skill, reprices swap legs in TRES Finance under ASC 845 (Nonmonetary Transactions) to bring swap clearing accounts to zero.

**Trigger.** The month has ended and a swaps or trade clearing account still shows a residual. Asking to apply ASC 845 to a population of swaps also brings in the skill, as do the terms "swap repricing", "equal value exchange", "counterparty fiat value", "clearing account net to zero" and "setBatchUseCounterpartyFiatValue".

**Parameters.** The user identifies the clearing account and scopes the work by date range or transaction hashes.

**Query.** The skill pulls the legs in scope through the TRES `subTransaction` query. Requested fields include `amount`, `balanceFactor`, `fiatValue`, `isManualFiatValue`, the parent `tx` with its classification activity, and `flowRule` with its `integrationAccount`. Results arrive 50 at a time so that calls do not time out, and they are merged into one JSON file.

**Planning.** The orchestrator script, `orchestrate_reprice.py`, reads that file and prints a preview to stdout. It leaves two files behind. `reprice_plan.json` lists the full plan with adjustments for each transaction, and `reprice_mutations.json` contains variables ready for the `setManualFiatValue` mutation. The canonical repricing code lives in `reprice_swaps.py`, which can also be run on its own when no orchestration is wanted.

**Approval.** Mutations are executed only after the user has approved them.